EU AI Act article numbers shifted during consolidation, which is the stated reason for verifying every pinpoint cite to the Act against the Official Journal text. The same caution extends to pinpoint citations generally (annex references, subsection letters, paragraph numbers, standard-clause references and article numbers), described as the citations with the highest fabrication risk and always needing confirmation in a primary source. These warnings come from `reg-gap-analysis`, a skill in Anthropic's claude-for-legal AI Governance plugin, which marks such citations from model knowledge with the tag `[verify-pinpoint]`.